Claude Opus 5.5 can't read the thinking blocks that Claude Fable 5.2 produces. When a conversation moves from Claude Fable 5.2 to Claude Opus 5.5, its text and tool calls stay, and the API drops the thinking blocks before the model receives them. The request succeeds and the dropped blocks aren't billed, but the first turn after the switch costs more and takes longer. Claude Fable 5.2 does read Claude Opus 5.5's blocks, so moving from `claude-opus-5-5` to `claude-fable-5-2` keeps earlier reasoning.